**Q: How does my client get told when an MCP resource changes?**

With Model Context Protocol (MCP) version `2026-07-28`, the client has to open a `subscriptions/listen` stream that includes the URIs of the resources it wants to follow. Resource update notifications require that stream. The request names the subscriptions the client wants, such as `toolsListChanged` and `resourceSubscriptions`.

```
Client -> Server: subscriptions/listen
Server -> Client: notifications/subscriptions/acknowledged
Server -> Client: notifications/* (tagged with subscriptionId)
```

The server first confirms with `notifications/subscriptions/acknowledged`. After that it streams `notifications/*` messages, and each of those messages is tagged with a `subscriptionId`.